**Keeping the sluggish first seconds out of the numbers**

Ingrid's Model Context Protocol (MCP) server is slow for a few seconds after it starts and then settles. She cares about the settled behaviour, so she has been running every stress test twice and discarding the first result.

MCP Inspector load testing has a warm-up for this. `--load-warmup <sec>` runs for that long first, at the same concurrency and rate as the real run, and leaves those calls out of every figure.

```bash
mcp-inspector --cli <server> --method tools/call --tool-name search \
  --tool-arg query=mcp --load --load-concurrency 20 --load-duration 30 \
  --load-warmup 5
```

The server first receives five seconds of traffic with up to 20 calls in flight, and none of it affects the latency or error-rate figures. The flag requires `--load`. The web client's load test panel offers a warm-up setting too.